A freelance translator has spent an hour with Claude polishing a style guide for her client. She now wants to hand the client a link to the finished text, and she would rather not copy everything into another app first.

The grtwo-docs plugin, listed in the Claude marketplace on claude.com, is built for this step. It lets a user publish shareable documents directly from Claude and manage them afterward, all without leaving the conversation. The translator can add it from its marketplace page with the "Add to Claude" button, connect through OAuth using her grtwo-docs account, and publish the guide from the same chat where she wrote it. Every publish gives back a URL, which she can send to the client. The plugin requires a Pro or Pro Plus subscription.